**Can my app swap the customer's user profile ID between prompts inside one running Claude Code process?**

No. Claude Code and the Claude Agent SDK send the ID as a custom header, and a custom header applies to the whole process. To attribute traffic to different end customers, run a separate process for each one, with this header set to that customer's `uprof_` ID:

```text
anthropic-user-profile-id: uprof_011CZkZCu8hGbp5mYRQgUmz9
```

A user profile is the record that lets Anthropic tell one end customer's API traffic apart from the rest of yours. Custom header setup is described at https://code.claude.com/docs/en/env-vars. Amazon Bedrock is the exception: if Claude Code or the Agent SDK runs against Bedrock, contact your Anthropic account team instead of using this method.